**We keep creating new repos in our GitHub org. A colleague says Code Review can cover all of them, future ones included, without us ticking each one. True?**

Your colleague is right. The Claude Code 2.1.304 changelog added an option in the Code Review admin settings to review every repository in a GitHub organization. That coverage includes repositories added later, so a repo created after the option is turned on gets reviewed too. With the option on, nobody has to select the repositories one by one. Look for it in Code Review's admin settings.